Five kinds of request cover scripted management of Claude's tools in Slack: browse the organization's named sets of access, read one, update it, attach it to a channel or workspace, and detach it. Those sets are Bundles, and the requests are the Bundle endpoints of the Claude Tag API (beta, Claude Enterprise organizations only). Attachment rules and text rules constrain them, and certain Bundles can't be changed by API. For a record of a Bundle change, look to Claude Tag Activity Feed events.